Tomás is writing a small HTTP wrapper for his game studio's internal tools. He wants to set the request headers once, in one place, before fetching the studio's agents from the Claude API, and he is unsure which version strings to use.

His call goes to List Agents (`GET /v1/agents`), part of the Claude API's Managed Agents beta. Anthropic's example requests for this endpoint send two version headers: `anthropic-version: 2026-10-21` and `anthropic-beta: managed-agents-2026-04-01`. The endpoint defines three headers, all marked optional: `anthropic-version` (a string), `anthropic-beta` (an array of beta values) and `anthropic-workspace-id` (a string).

Tomás copies the two values used in the examples and adds his API key as a bearer token:

```bash
curl https://api.anthropic.com/v1/agents \
    -H 'anthropic-version: 2026-10-21' \
    -H 'anthropic-beta: managed-agents-2026-04-01' \
    -H "Authorization: Bearer $ANTHROPIC_API_KEY"
```